A customer of Tomasz's garden equipment shop wants her money back long after the return period ended. He suspects something else could help her but cannot remember what his own support pages promise.

In Anthropic's Small Business plugin, the ticket-deflector skill's refund-denial example calls the policy check "the step that decides this reply." Two things are read before any drafting: the written refund policy and the relevant help-centre articles.

The sample scenario shows why both matter. The refund policy accepts returns within 60 days of purchase, for items unused or defective on arrival, so a fourteen-month-old stand mixer does not qualify. The help-centre article "Appliance warranty claims" says stand mixers carry a two-year manufacturer warranty covering motor and gearbox failure, and that the business files the claim on the customer's behalf. The refund is unavailable, but a remedy that costs the customer nothing exists.